Commure's engineers, in the words of CEO and founder Tanay Tandon, "are orchestrating agent fleets, shipping fixes to production data problems the same day they're found, and running multiple PRs in flight simultaneously." A PR is a pull request, a proposed code change. Tandon gave one example in Anthropic's "The Claude Code guide for startups" (August 20, 2026): an engineer ran an initiative of roughly 13 tickets with Claude subagents working in parallel, each of which owned one ticket and its PR.